**Q: I figured that when Claude traces how tables depend on each other with the Data Analyst plugin, it begins at the raw data and follows it forward. Is that how it works?**

It starts at the other end. The `/explore-data` skill of Anthropic's Data Analyst plugin tells Claude, when exploring an unfamiliar data environment, to begin with the "output" tables, meaning the tables that reports or dashboards consume. The next step is to trace upstream by asking which tables feed into those outputs. Raw data does come into the process, but later: identifying the raw, staging and mart layers is the third step, and mapping the transformation chain from raw data to analytical tables is the fourth.